A lab that plans to work with Claude only in the Claude web app would get no coverage for that usage from Anthropic's free research credits. A lab that sends requests to standard Claude models through the API is the kind whose usage the credits can cover. The distinction exists because the award is restricted to API use with the standard model suite, which is how credits work under Anthropic's AI for Science Program.